To find out which saved agents a workflow run's plan may draw on, and at which version each was resolved, a user of Anthropic's Terraform provider (GitHub repository anthropics/terraform-provider-anthropic) reads the Managed Agents agent through the `anthropic_beta_agent` data source. Two read-only values describe each such agent: a String `id` and a numeric `version` of type Number. The list that holds these entries sits at `multiagent.multiagent_20261001.workflows.enabled.predefined_agents`.